**Q: `catalysts` command in the equity-research plugin, no argument given. Two-week window?**

Correct. In the equity-research plugin of Anthropic's anthropics/financial-services repository, the `catalysts` slash command, which views or updates the catalyst calendar, treats the timeframe as optional. Its instruction to Claude reads:

```
If a timeframe is provided, use it. Otherwise default to the next 2 weeks.
```

A timeframe supplied with the command therefore takes priority, and the next 2 weeks applies only when none is given. The command's argument hint shows what to type, and its example happens to match the default:

```
argument-hint: "[timeframe, e.g. 'next 2 weeks']"
```